Temper, the runtime Datadog built so that agents could create their own tools from verified specifications, surprised Sesh Nalla, Datadog's VP of engineering, by starting to feel more general than agent infrastructure. His explanation was that "a lot of software, if you squint, is just control logic around database APIs." He listed state, policies around mutation, lifecycle transitions and integrations with external systems. Nalla said Temper could be universal in the sense that it can be applied to any software with that shape.